**MCP servers MUST NOT initiate requests**

Servers implementing the Model Context Protocol (MCP) specification, revision 2026-07-28, MUST NOT initiate JSON-RPC requests. The matching statement for the other side is that clients do not send JSON-RPC responses. Requests therefore travel from client to server, and responses, meaning results or errors, travel from server to client.